**Messages go through, but the usage report returns 403**

A developer on Claude Models on Google Cloud (Anthropic managed) may send messages without trouble and then hit an HTTP 403 when asking how much was used or spent. That pattern fits someone granted only `roles/claude.user`. The cost route, `GET /v1/organizations/analytics/cost`, demands the IAM permission `costAnalytics.list`. The two usage routes, `GET /v1/organizations/analytics/usage` and `GET /v1/organizations/usage_report/messages`, demand `usageAnalytics.list`. Neither the User role nor the Viewer role carries them, so the predefined role to grant for reporting is `roles/claude.admin`.